**Q: Gateway hosted outside Google Cloud, and we'd rather not use a service account key. Can the `vertex` upstream use Workload Identity Federation?**

Yes. A Claude apps gateway running somewhere other than GKE, Cloud Run or GCE can reach Google Cloud's Agent Platform this way:

1. Set up Workload Identity Federation.
2. Create a credential configuration file with `gcloud iam workload-identity-pools create-cred-config`.
3. Put that file on the gateway.
4. Set the `GOOGLE_APPLICATION_CREDENTIALS` environment variable to the file's path.
5. Use `auth: {}` on the `vertex` upstream in `gateway.yaml`.

One warning applies if you picked a token file as the credential source: you have to refresh that file before the token inside it expires.